**Claude Cowork product guide: the first ten minutes**

Anthropic's Claude Cowork product guide recommends that new users pick one real task they were about to do themselves and hand it over, and it warns against starting with a toy prompt. Its reasoning is that one real task teaches more about Claude Cowork's strengths, weaknesses, and context needs than ten demos. It suggests three starters: a one-page brief from a folder of PDFs, a status update drafted from last week's messages in one Slack channel, and a messy spreadsheet whose columns are cleaned and turned into a chart.